**Proportional verification in Claude Code**

Proportional verification is the rule for checking work that Claude Code did without supervision: the depth of the check should match how little the run was watched. After a short session in which you saw the messages scroll by, a quick glance is enough. An unattended run, or a job that fired in continuous integration with nobody in the loop, calls for a real check. No person saw what such a run did, so its actions have to be reconstructed after the fact.